**Bringing HTTP to local MCP servers**

A local Model Context Protocol (MCP) server that runs as a subprocess has security and lifecycle guarantees the maintainers want to keep, yet HTTP-native features need a separate design to work there. Their proposed remedy is for local servers to speak Streamable HTTP across stdin/stdout, leaving MCP with only one binding. They think HTTP/2 can supply multiplexing on that channel. The Transports Working Group owns the work, which the 2026-11-16 roadmap titles "HTTP over stdio" and presents as current thinking without a firm commitment.